**Checking and fixing code style in the Ruby SDK repository**

To format code and fix all lint issues automatically in anthropics/anthropic-sdk-ruby, a contributor to the Anthropic SDK for Ruby runs:

```bash
$ ./scripts/format
```

To lint and typecheck, the command is:

```bash
$ ./scripts/lint
```

Both draw on a bundle of their own, `lint/Gemfile` with `lint/Gemfile.lock`. The lint script installs that bundle's gems when they are absent, and it works on the oldest Ruby the library supports, the version recorded in `.ruby-version`.